A field researcher reaches a slow server through a gateway that pings his phone for approval. By the time he taps it, Claude Desktop has given up with `Connecting to <host> timed out`.

When an SSH connection in Claude Desktop times out, increase `ConnectTimeout` in `~/.ssh/config` on your computer. The value depends on the route:

- **Through a jump host (an intermediate machine) or a `ProxyCommand`**: more than 90 seconds, plus any time that the jump host waits for you, such as for a phone approval.
- **A remote machine that takes more than 30 seconds to respond**: more than its response time, because Desktop's default `ssh` timeout is 30 seconds.

If the researcher needs about 40 seconds to approve, a value above 130 fits. An approval that the remote machine itself waits for is different: it allows at most 75 seconds, however high `ConnectTimeout` is.